**Q: When I create a Claude Managed Agents agent with the Go SDK, I figure `Model` is just a string like "claude-opus-5-6". Right?**

Not quite: the model ID string goes inside a config struct. In `anthropic.BetaAgentNewParams`, the `Model` field takes an `anthropic.BetaManagedAgentsModelConfigParams`, and you put the model identifier in its `ID` field. Here is how that looks in the beta call that creates an agent:

```go
agent, err := client.Beta.Agents.New(ctx, anthropic.BetaAgentNewParams{
    Name: "GitHub Assistant",
    Model: anthropic.BetaManagedAgentsModelConfigParams{
        ID: "claude-opus-5-6",
    },
})
if err != nil {
    panic(err)
}
```

Agents are persistent, so make this call once during setup, store `agent.ID`, and reference that ID whenever you create a session.